A real estate agent has a client on the phone asking for the brochure of a lakeside property. Her agency has years of digital brochures in Flipsnack, and she can recall only a word from the name.

With the Flipsnack connector for Claude, she can ask Claude to search her collections, the flipbook items in her Flipsnack account. The connector lists and searches collections in three ways: by status, by folder or by keyword. The remembered word serves as a keyword, and if she knew where the brochure was filed she could look by folder.

Once the right one turns up, the connector can open the full details of any collection, and those details include its direct link, which is what she needs for the client. Its tools include `collection_get_list` and `collection_get_collection`.